**Q: We use Claude Approvals. Someone approves a PR, the author pushes again, and I want the policy to know whether that push was a small tweak or a real change. Is there anything built in?**

Yes, use `claude/diff`. It is one of the two prebuilt classifiers in Claude Approvals, which is in public beta for organizations on Team and Enterprise plans. A classifier answers a question about a change, and `claude/diff` tells a rule how much the pull request changed since an approval or an earlier answer. It gives one of three answers: `trivial`, `same_intent`, or `different`.

Read it in a condition under `reuse`, the part of your policy that says what continues to count after a push. Because it is prebuilt, you only write its name and don't create a definition for it.